Sign-in for the standalone Claude Code command-line tool through Claude for Government finishes in the user's browser. The browser therefore has its own network requirements. It needs to reach the Claude for Government host, that host's sign-in service, and the agency's identity provider. These are the same destinations that the browser needs for Claude Desktop sign-in.